**Two PDFs in one chat, listed under different keys. Why?**

*Hi all, I just started with the Compliance API on our Claude Enterprise org. One PDF sits in `files`, the other in `generated_files`. Same format, so what's the rule?*

Origin decides it, not format. In a Get chat messages response, `files` lists what the user attached to the message, in the form claude.ai stored it: PDFs, images, spreadsheets, documents, and text attachments such as pasted text. `generated_files` lists what the assistant created through tool use during the conversation, for example PDFs, spreadsheets or slide decks. Your second PDF came from the assistant's tools. For the first, check the message's `role`, because `files` on an assistant message can also hold files that Claude gave the user from a session in the cloud.